**Anatomy of a `tool_addition` or `tool_removal` message**

`tool_addition` and `tool_removal` each appear as a block in the `content` of a `"role": "system"` message that the application appends to `messages[]`. They belong to mid-conversation tool changes, a Claude API beta (header `inline-tools-2026-09-15` or `mid-conversation-tool-changes-2026-07-01`; not on Claude Sonnet 5). The block's `tool` field can identify its target with a `tool_reference`, which holds the tool's name. A system message containing a removal has to sit immediately before an assistant message or come last in `messages`. In Python:

```python
{"role": "system", "content": [
    {"type": "tool_addition", "tool": {"type": "tool_reference", "name": "search_database"}},
]}
```